Behind a load balancer, a screenplay-feedback service sometimes picks up the wrong session's PKCE verifier when it trades an approval code for tokens. The developer adds a retry with the correct verifier, and that fails as well.

Claude Platform OAuth (beta, and able to change) returns `invalid_grant` when a code doesn't match the `code_verifier` or `redirect_uri`, and a mismatch uses up the code. The retry is therefore presenting a spent code, and a new approval is needed.

At the code exchange, `invalid_grant` has other causes too. The code may have expired (it lasts 5 minutes) or been used already. The person who approved may have signed out. The customer may have approved again with the same scopes while their connection has a refresh token. A refresh request can also return `invalid_grant`, which calls for separate refresh-failure handling.